A market-monitoring agent starts with an Anthropic-defined server tool. Midway through a session, the developer tries to swap in a home-built custom tool under that same name, and the Messages API request fails with a 400.

The failure comes from a naming rule in Claude Platform's inline tool definitions, the `inline-tools-2026-09-15` beta for models such as `claude-opus-5-6`. A `tool_definition`, which is a full definition carried by a `tool_addition` block in a `role: "system"` message, can't reuse the name of a different type of tool. Doing so returns a 400 error with `error.details.error_code` set to `tool_name_conflict`.

Giving the custom tool its own name avoids the clash. A newer version of the same tool doesn't count as a different type, so upgrading the server tool under its existing name doesn't trigger this error.